**The `Errored` arm of a Message Batch result match (Rust)**

`MessageBatchResult::Errored(result)` is how a failed request in a Claude Message Batch shows up in the Anthropic Rust SDK. The error sits in `result.error`. Passing a reference to it into `anthropic::ErrorEvent::from` and calling `.kind()` gives the error kind, which can be logged with the `{:?}` format next to `id`, the request's `custom_id`.

```rust
MessageBatchResult::Errored(result) => {
    eprintln!("[{id}] {:?}", anthropic::ErrorEvent::from(&result.error).kind());
}
```